**If we link our organizations to accept ZDR terms once, can we unlink later?**

Not by yourselves: you can't undo a link between organizations in Anthropic's Verification Portal on your own. That makes it a decision to settle before an admin accepts the terms for offering zero data retention (ZDR) on Claude to your end customers (your own customers).

For organizations that aren't linked yet, there are two routes:

- **Keep them separate.** An admin accepts the terms in each organization.
- **Link them.** Check for reasons to wait, link the organizations at https://portal.anthropic.com/linked-accounts, and accept once.

A company with three unlinked organizations, for instance, either accepts three times or links them and accepts a single time.